Account deletion is where `MemoryStore.clear` belongs in the reference agents of anthropics/commerce-agents. Like `MemoryStore.delete_fact`, `enable_memory` and `memory_retention_days` (`with_retention`), it takes effect on every execution path and leaves prompt and tool bytes unchanged. Routes for reading and deleting memory are provided in the examples by `install_memory_routes` in `examples/demo_common/memory.py`. The subject that memory attaches to is a shopper's `user_id` or an operation's `merchant_id`, and each role's `executor.py` covers this in `memory_subject`.